**Questions and answers on `anthropic_beta_bedrock_agents`**

These answers concern the `anthropic_beta_bedrock_agents` data source of the Anthropic Terraform provider, a public beta provider kept in the repository anthropics/terraform-provider-anthropic. The data source returns agents as entries in its `items` attribute.

*Do I need to list `managed-agents-2026-04-01` in `betas`?*
No. That value is always sent in the `anthropic-beta` header. The header is built from three parts: this fixed value, the `betas` configured on the provider, and any strings that you put in the data source's own optional `betas` list.

*Does `max_items = 0` return an empty list?*
It does the opposite. `max_items` is a number that sets the maximum count of items to fetch, and a value of 0 is treated the same as leaving it unset: all items are fetched.

*Is `resource_arn` an IAM role ARN?*
It is not. The attribute holds the ARN of the agent itself.

*Can `resource_arn` change or be missing?*
It never changes. It can be missing, though: for an agent that was created without an ARN, the attribute is null.

*Which version does an entry show?*
That depends on the kind of list. In the list of agents, `version` is the agent's current version. In the list of a single agent's versions, each item shows a different one.

*How is the version number assigned?*
Numbering begins at 1, and the number goes up when an update changes the agent.